A ticketing platform for concert venues has an assistant that reveals pre-declared tools by reference, and it is now adding tools defined on the fly. The developer wonders whether the request needs a second beta header, and whether the rules on where a change may sit have loosened.

On the Claude API, `inline-tools-2026-09-15` alone is enough. It enables tool changes by value, where a `tool_addition` carries the full definition, and it also covers changes by reference, where a block points to a tool by name rather than defining it. Sending `mid-conversation-tool-changes-2026-07-01` alongside it is unnecessary.

Placement works as before. Changes go in appended `role: "system"` messages, and a tool change still may not come directly after a paused assistant turn. Any guard the venue assistant already has for that case should stay in the code.